A utility's developer starts hand-writing infrastructure scripts for a bucket and key, thinking that safeguarding the internal outage-summary bot is a solo job. His manager asks who else has to be booked.

Enterprise Frontier Safeguards (EFS), in beta on Claude Models on Google Cloud (Anthropic managed), involves three kinds of people, and the Claude Console supplies a setup file for the cloud work.

A cloud admin runs that setup file. It creates the Google Cloud Storage bucket and a key, and it gives Anthropic access. An Organization Admin works in the Claude Console to connect the bucket, turn on EFS for each workspace and attach any key. After setup, the company's own reviewers review Safety Cases.

The developer can drop his scripts, book the cloud admin and the Organization Admin, and ask his manager to name the reviewers, whose work continues once EFS is running.